**Why won't the daily production report just re-plan the whole day when a machine goes down?**

The `daily-production-report` skill in Anthropic's Claude for Manufacturing plugin sets a hard scope line on rescheduling: one or two traced moves, never a re-optimised day. A traced move is one whose consequences are followed through, including what it displaces and what still misses its date. The skill's stated reason is that "a plausible-looking schedule that quietly violates constraints is worse than no proposal at all." It tells Claude to read `reference/reschedule-scope.md` before proposing any move, and the moves are drafted for the scheduler and never applied.